Have both identifiers of your Google Cloud project at hand before setting up Enterprise Frontier Safeguards (beta) customer-owned storage. The ID, for example `acme-claude-storage`, is typed into the Claude Console at the Terraform download and later passed as `-var "project_id=acme-claude-storage"`. The number goes to Terraform as `-var "project_number=123456789012"`, and it is also the only identifier Anthropic accepts when the Admin API registers the bucket. There it must be a quoted string, in the field `provider_config.project_number`:

```python
provider_config = {
    "type": "gcp",
    "project_number": "123456789012",  # the number, not the project ID
    "bucket_name": "acme-claude-retention",
    "region": "us-east5",
}
```